**Claude Code keyboard shortcuts in JetBrains IDEs**

`Cmd+Esc` on Mac, or `Ctrl+Esc` on Windows and Linux, is the quick launch shortcut of the Claude Code JetBrains plugin: it opens Claude Code straight from the editor. Clicking the Claude Code button in the UI does the same. `Cmd+Option+K` on Mac, or `Alt+Ctrl+K` on Linux and Windows, is the file reference shortcut, which inserts a reference like this one:

```text
@src/auth.ts#L1-99
```